Is an agent's shell fenced off from the machine it runs on? When you host Claude Managed Agents yourself, the worker that executes the agent's tools does not do that fencing. A command from the agent can do what the worker process can do and connect where that process can connect, because the tool involved, `bash`, is a genuine shell. Isolation therefore depends on the worker's surroundings. A manually started worker belongs in a throwaway container or VM that contains nothing worth protecting.